**Q: "Never goes down." Problem?**

Anthropic's marketing-claims-review skill (product-legal plugin, claude-for-legal repository) uses that exact line as an example of an absolute claim. Absolute claims leave no room for error, because a single counter-example makes them false. Its fix pattern swaps the line for "99.9% uptime", backed by an SLA (service-level agreement) that defines the figure.

Related patterns work the same way. "100% accurate" becomes a specific, substantiated percentage tied to a benchmark. "Always" becomes "Typically", and "Every" becomes "Most".

The skill also says to research whether qualifications cure the issue in the applicable jurisdiction.